A single mistyped line in a deployment script took a library-catalogue service offline. The agent that made the edit never sought review, since the change looked small. The maintainers want wording that removes this discretion.

The advisor tool (beta, tool type `advisor_20260301`) lets an executor model consult a stronger advisor model mid-generation. Anthropic's system prompt block for Claude Haiku 4.5 coding workloads and its checkpoint block for Opus executors share this text:

```text
Hard rule: your first write_file, edit_file, or state-changing bash call on a task must be preceded by an advisor call in the same or an earlier turn. Read-only orientation commands (ls, cat, grep, find) are not state-changing. This is a checkpoint, not a difficulty judgment. It applies to one-line edits too.
```

The agent may still explore freely beforehand. Each block has limits: the Haiku block costs accuracy on lookup-heavy work, and the Opus block is only for observed under-calling, never a default.